# Replace, patch or remove: how Update Session treats each field

The beta Managed Agents endpoint Update Session (`POST /v1/sessions/{session_id}` in the Claude API) defines five body parameters, all optional: `agent`, `budget`, `metadata`, `title` and `vault_ids`. The last is not yet supported, so any request that sets it is rejected. Three of the others follow distinct rules for combining new values with old ones.

**Full replacement.** Inside `agent`, the lists `mcp_servers` and `tools` are overwritten whole. Whatever array the request contains becomes the session's list, an empty array clears it, and leaving the field out keeps it as it was. Entries of `mcp_servers` are `BetaManagedAgentsURLMCPServerParams`. Entries of `tools` may be `BetaManagedAgentsAgentToolset20260401Params`, `BetaManagedAgentsMCPToolsetParams` or `BetaManagedAgentsCustomToolParams`. An `agent` update is valid only when the session is not running and was created from an agent or deployment reference.

**Patch.** The `metadata` map changes key by key. A string value upserts a key, meaning that it adds the key or overwrites its value. A null value deletes the key. Omitting `metadata` preserves everything stored there.

**Replace or remove.** The `budget` field is the session's enforced spend ceiling. An object replaces the budget of a session that was created with one, `null` removes the budget, and omission preserves it. Any non-terminated session status permits the change. A removed budget cannot be re-added, and a session created without a budget cannot gain one.

| Field | To keep | To change | To empty |
|---|---|---|---|
| `agent.tools`, `agent.mcp_servers` | omit | send the complete list | `[]` |
| `metadata` | omit | send the changed keys | set a key to `null` |
| `budget` | omit | send an object | `null` |